**Q: Small Business plugin, lead-finder skill: what do the fit numbers mean?**

Fit makes up 40% of a lead's score in this skill from Anthropic's Small Business plugin. It measures how closely a company matches the customer profile from `icp_method.md`, on a scale of 0 to 10 split into five bands:

- **9–10:** The company matches every profile criterion.
- **7–8:** It matches the core criteria but is off on one secondary dimension.
- **5–6:** It is plausible but missing something that matters.
- **3–4:** It is adjacent, and worth including only if its signal (evidence of something happening there right now) is strong.
- **0–2:** It is not included.